`planning-goals`, a skill of the customer-facing shopping agent in Anthropic's anthropics/commerce-agents repository, tells Claude to attach one pick to each step of a multi-item plan, a step being one part of the goal such as a day or a room. A second option is added only where the choice costs the customer something either way. The skill's own example of such a choice is price against durability.